# Shift handoff: staging worker for Managed Agents

**Context for whoever picks this up.** Staging uses Claude Managed Agents (beta) with a self-hosted environment. A TypeScript `EnvironmentWorker` runs the agent's tools on our host and copies each session's memory stores under `/mnt/memory`.

**Closed: stalled session.** Someone killed the worker, and a session then went `idle` with `requires_action` shortly after the next claim, with no error event. The worker log read `something already exists at the memory store's path`, which means the killed process left its store directory in place. I removed the directory that the log named. Edits in it that hadn't synced are gone. With the host clean, I sent `user.interrupt`; that re-queues the work so the following claim attempts the mount again, and this time it succeeded. If it recurs, repair the host before interrupting.

**Open: missing token.** A second worker logs `the work item carried no sessions token` and fails its work items. One cause is a spawn script that omits `ANTHROPIC_WORK_SECRET`, but this worker polls and runs in one process. The other cause is that memory on self-hosted environments isn't enabled for the organization the worker belongs to. For an in-process worker that still logs this line, the step is to contact support, and I have opened a request.

**Reminder: queue commands.** These two commands inspect the work queue and stop a work item:

```bash
ant beta:environments:work stats
ant beta:environments:work stop
```

They are control-plane commands that use the API key, not the environment key. Run them from the operations box. The worker host must not hold that organization-scoped key, because agent tool calls could get at it there.